**Q: Is there a compromise chunking option for RAG with Claude on Vertex AI that keeps sentences together? Python, please.**

Sentence-based chunking offers a good middle ground for RAG (Retrieval Augmented Generation):

```python
import re

def chunk_by_sentence(text, max_sentences_per_chunk=5, overlap_sentences=1):
    sentences = re.split(r'(?<=[.!?])\s+', text)
    chunks = []
    start_idx = 0
    while start_idx < len(sentences):
        end_idx = min(start_idx + max_sentences_per_chunk, len(sentences))
        current_chunk = sentences[start_idx:end_idx]
        chunks.append(' '.join(current_chunk))
        start_idx += max_sentences_per_chunk - overlap_sentences
        if start_idx < 0:
            start_idx = 0
    return chunks
```

The regular expression splits at whitespace that follows a period, exclamation mark or question mark. Each group of up to five sentences, by default, is joined with spaces into one chunk. `start_idx` then advances by `max_sentences_per_chunk - overlap_sentences`, which is four with the defaults, so neighboring chunks share one sentence.